The list-workspaces request, sent with no filter, names no resource, so its status explains a `404` that has no error code. Reuse the key and headers of the failed Claude Tag API call (beta, Claude Enterprise only). A `200` puts the fault in an ID in the failed request's path, body or query. A `404` means `anthropic-beta: experimental-claude-tag-2026-10-21` is missing or the API isn't enabled for your organization. Any other status is an error to fix first. For a failed channel setup request, check the setup conditions before running this test.